`allow_mcp_servers`, when left at `false` in a Claude Managed Agents (beta) cloud environment with `limited` networking, can block session creation. The request fails with a 400 error if the agent declares an MCP server whose host is missing from `allowed_hosts`, the list of reachable hosts. Any agent it can delegate to is checked the same way. Either add the host to `allowed_hosts` or set the flag to `true`, as in this Python `networking` value:

```python
"networking": {"type": "limited", "allow_mcp_servers": True}
```